`hooks/hooks.json` holds the hook configuration of the sample `code-quality` plugin, the standard example in the plugin-structure skill of plugin-dev (GitHub repository anthropics/claude-plugins-official). The hook's script is nested beneath it in a `scripts/` folder inside `hooks/`. A second, top-level `scripts/` directory is separate and holds two other scripts:

```
hooks/hooks.json
hooks/scripts/validate-commit.sh
scripts/run-linter.sh
scripts/generate-report.py
```